At a veterinary clinic chain, a developer wants a checklist to run over the visit-summary service before pointing it at Claude Sonnet 5.6 (`claude-sonnet-5-6`), so that bad requests are caught in code review instead of in production. Five Messages API rules belong on that list, because breaking any one can return a 400 error:

1. Omit `thinking`, or set its type to `"adaptive"`, the mode in which the model determines when and how much to think. Turning thinking off or setting a thinking budget isn't allowed.
2. When sending thinking blocks back, leave everything before them unchanged.
3. Set tool choice to `auto` or `none`, and replace `any` or `tool` with an alternative to forced tool use.
4. Omit `temperature`, `top_p` and `top_k`.
5. Don't end `messages` with a prefilled assistant turn, meaning a reply that the code has already started for the model.